**I've run a lot of post-close workplans, and what I care about is whether a deadline is contractual or just good hygiene. How does the claude-for-legal integration tracker describe each task?**

It has a field for that. In the integration-management skill of the corporate-legal plugin (Anthropic's anthropics/claude-for-legal repository), every workplan item has a `deadline_basis` of `pa-obligation` (a purchase agreement obligation), `regulatory` or `best-practice`. The `owner` is `legal-owns` or `legal-supports`, the priority runs from `critical` to `low`, and `blocker` and `depends_on` record what is holding an item up and which item it waits on. The relevant fields:

```yaml
  owner: "[legal-owns / legal-supports]"
  workstream: "[legal / hr / it / finance / real-estate / other]"
  priority: "[critical / high / medium / low]"
  deadline_basis: "[pa-obligation / regulatory / best-practice]"
  status: "[not_started / in_progress / complete / blocked / deferred]"
  blocker: "[description or null]"
  depends_on: "[item id or null]"
```